**Glossary: the fields of an `agent_toolset_20260401` entry**

These terms belong to Claude Managed Agents (beta header `anthropic-beta: managed-agents-2026-04-01`) as used in raw JSON request bodies. All of them appear in this example:

```json
{
  "type": "agent_toolset_20260401",
  "default_config": { "enabled": true, "permission_policy": { "type": "auto" } },
  "configs": [
    { "name": "web_fetch", "enabled": false },
    { "name": "web_search", "enabled": false }
  ]
}
```

**`agent_toolset_20260401`.** The `type` of the item in an agent's `tools` array that represents the agent toolset. Its settings come in two layers, defaults and exceptions.

**`default_config`.** The first layer: exactly one object, holding defaults for the toolset as a whole. It is not limited to one setting. The example sets `enabled` and `permission_policy` in the same object.

**`configs`.** The second layer: an array in which each object makes an exception for a single tool.

**`name`.** Inside a `configs` object, the field that picks the tool. Examples are `bash`, `web_fetch` and `web_search`.

**`enabled`.** A boolean that appears on both layers. In a `configs` object, `"enabled": false` switches the named tool off. In the example's `default_config`, `"enabled": true` is the toolset-wide default.

**`permission_policy`.** An object with a `type` field, written `"permission_policy": { "type": "auto" }`.

**`auto`.** The policy type under which a tool call can pause until it is approved or refused.

**`allow` and `deny`.** The answers to a paused call. When a run has no one watching it, `deny` is the safe reply. Sending `allow` for every paused call is never appropriate.